**Q: New to this. My internal MCP servers are in a private network, and my team says the tunnel piece has to go on our Kubernetes cluster. What do I install it with, and can anyone use it?**

Install it with the Anthropic Helm chart. The piece your team means is the tunnel stack, which runs inside your network and dials in with the tunnel token. No traffic flows through a tunnel created in the Claude Console until that stack is running. The Helm deployment guide covers both programmatic access and the manual flow:

`https://platform.claude.com/docs/en/agents-and-tools/mcp-tunnels/deploy-helm`

Access isn't automatic. MCP tunnels on Claude Platform are in research preview, so request access first at `https://claude.com/form/mcp-tunnels`.